To replace an environment key that a restored database doesn't contain, let Helm issue a new one. In self-hosted Claude Managed Agents on Kubernetes, the server's `helm upgrade` recreates a deleted environment Secret and puts a fresh key in it. Check the log of the environment's key-check Job before deleting anything, because any unrelated error calls for keeping the Secret and fixing that error. Run `kubectl -n <namespace> delete secret <name>` only if the log reads `Secret {namespace}/{name} records key {key}`.